Three weeks before signing, a junior associate on an acquisition is handed hundreds of the target company's agreements. She must find the problems in them, prepare the schedules, and keep track of what is still open before closing.

Anthropic lists the Corporate Legal plugin for Claude for M&A diligence at scale. It extracts issues from a data room (the collection of deal documents under review), builds disclosure schedules, drafts board consents, and tracks the closing checklist. It also runs tabular review across hundreds of agreements. The plugin's setup is modular, covering deals, board work, public company governance, and entity compliance, so it addresses corporate work beyond a single transaction. Like the other legal practice-area plugins, it can run in Claude Cowork and the Microsoft 365 add-ins for desktop use, with the associate reviewing and approving what it produces.